A lab-booking assistant for staff is finished, and its developer at a private university is stuck on paperwork. A friend at a state university said that universities can leave the money and ownership questions blank.

That advice holds for the friend, not for him. In the Enterprise Frontier Safeguards (EFS, in beta) application, a private university adds an accreditation ID and can skip only the registration number, so he still collects a finance figure and the majority owner. A public university gives an accreditation ID plus a government web page that names it, and can skip the finance figure, majority owner and registration number. A public body, such as a government agency, gives the government web page and can skip the finance figure, majority owner and registration details. A separate legal entity, or a government-owned or controlled lab, enterprise or fund, still gives its registration details.